**`tool_choice="required"` returns a 400 when I switch my OpenAI SDK code to Claude. Would naming the function work better?**

Naming the function runs into the same restriction. Claude's OpenAI SDK compatibility layer rejects forced tool calls on some models with a 400 error, and both forms count as forcing: the value `"required"` and a named function. The limit applies to certain models and not to all of them, so whether a forced request succeeds depends on the Claude model you pick. Where you get the error, set `tool_choice` to `"auto"`, which does not force a tool call.